**Q: I updated a worker agent, but my Bedrock coordinator still uses the old version. I never pinned one in Terraform, so why isn't it following the latest?**

An omitted version does not track new versions. In the Anthropic Terraform provider's `anthropic_beta_bedrock_agent` resource, `version` in `multiagent.coordinator.agents.agent` stays, when omitted, at the version that was latest when you added the agent. Removing it keeps the current version. An omitted version moves to the latest when `id` or the entry's position in a list changes.

To follow new versions, set it to the referenced agent's `version`:

```terraform
agent = {
  id      = anthropic_beta_bedrock_agent.worker.id
  version = anthropic_beta_bedrock_agent.worker.version
}
```

If specified, `version` must be at least 1.